**Could someone rank the cloud platforms by how many Claude models take `output_config.effort`?**

`output_config.effort` is the Messages API field that controls how many tokens Claude spends on a response, and the number of models listed for it ranges from 18 down to 7:

| Cloud platform | Models |
| --- | --- |
| Claude Models on Google Cloud (Anthropic managed) | 18 |
| Claude Models on Google Cloud (Google managed) | 18 |
| Microsoft Foundry (hosted on Anthropic) | 18 |
| Amazon Bedrock (bedrock-runtime) | 17 |
| Claude Platform on AWS | 15 |
| Amazon Bedrock | 11 |
| Microsoft Foundry (hosted on Azure) | 7 |

These counts are for the Messages API alone. A longer list doesn't always contain a shorter one: Claude Mythos 5 is among Amazon Bedrock's 11 models but not among the 17 on Amazon Bedrock (bedrock-runtime).